`created_at.lt` and `created_at.lte` set the upper time bound on the Claude Platform Compliance API local session list (`GET /v1/compliance/apps/sessions/local`), while `created_at.gte` and `created_at.gt` set the lower one. When both kinds are supplied, the upper bound has to be after the lower bound, or the endpoint returns a 400 `invalid_request_error` naming the two parameters, such as `created_at.lt must be strictly after created_at.gte.` Equal bounds pass only for `created_at.gte` with `created_at.lte`. Send a later upper bound, or omit one bound.